Routine redaction, where a harness masks content in conversation turns as a matter of course, should run before a turn is first sent to Claude. The Claude API's prefix check asks whether the conversation before a replayed `thinking` block is unchanged, so altering a turn that was already sent is an edit to that history. A one-off removal of a secret, injected text or personal data that must be deleted is a different case: it goes ahead after sending, together with deletion of the later thinking blocks.